**Q: Which endpoints does the Claude API give me for managing Slack channels in Claude Tag?**

There are five, all part of the Claude API's beta, organization-level Slack Channels group for Claude Tag:

```
POST   /v1/organizations/claude_tag/slack_channels        Set Up
GET    /v1/organizations/claude_tag/slack_channels        List
GET    /v1/organizations/claude_tag/slack_channels/{id}   Get
POST   /v1/organizations/claude_tag/slack_channels/{id}   Update
DELETE /v1/organizations/claude_tag/slack_channels/{id}   Remove
```

Set Up and List use the collection path, while Get, Update and Remove take a channel's identifier as `{id}`. Set Up returns that identifier along with the channel. Updating a channel's settings is a POST to the channel's own path, so the same method covers both setting a channel up and changing it, and the path tells the two apart.